**Q: Claude for Teachers is free permanently with unlimited use, so there's no date I need to watch, correct?**

No, there is a date, and there are limits. Anthropic's offer for Claude for Teachers, its free offering for US K-12 educators and districts, reads: "Sign up by June 30, 2027 for your full year of free access." The stated commitment is therefore a full year of free access for those who sign up by that date. Three conditions accompany it. Extra usage limits apply, the prices shown don't include applicable tax, and prices and plans are subject to change at Anthropic's discretion.